**Q: I maintain a wrapper for our self-hosted runner that tacks `--append-system-prompt` onto the Claude Code launch. Do I have to touch it after upgrading to 2.1.281?**

Yes. Claude Code 2.1.281 changed self-hosted runners to hand system prompts to Claude Code as private files instead of as command-line text, so large prompts no longer fail the launch. As a result, a wrapper or `command` hook that appends one of the inline flags must move to the file version:

```text
--system-prompt          ->  --system-prompt-file
--append-system-prompt   ->  --append-system-prompt-file
```

For your wrapper, that means replacing `--append-system-prompt` with `--append-system-prompt-file`. The same requirement applies when a `command` hook adds the flag.